The status that Delete project returns tells a Claude Enterprise caller what happened to a project in the new projects experience (the kind with `is_coordinated: true`). In the Compliance API, the outcomes read as follows:

- **200:** the project is gone.
- **403:** organization settings refused the delete.
- **409:** sessions are blocking the delete.
- **Timeout, 429, or 5xx:** treat it as a partial delete and follow the retry rules. Sessions that were already deleted stay deleted, and a call that returns the `x-should-retry: false` header should not be repeated.